**Speeding up Claude outside threads**

To change how quickly Claude works outside any thread in a Slack channel, you need to reach the channel's own Claude Tag session, and the way to do so is sending `@Claude !fast` as a top-level message. Thread sessions aren't touched by it. There is one placement trap when reversing the change. The confirmation arrives as a reply under the command, which makes that thread look like the place to continue, yet `!fast off` has to go at the channel's top level too.